**Q: Why is `new_checksum` null on some onboarding guide activities and `previous_checksum` null on others?**

The nulls are meaningful. In the `claude_code_team_onboarding_guide_updated` activity, which the Claude Compliance API returns from `GET /v1/compliance/activities`, the two fields are checksums of a Claude Code team onboarding guide's content on either side of the change.

`new_checksum` is the checksum after the change, and it is null when the guide was deleted. `previous_checksum` is the checksum before the change, and it is null when the guide did not exist. A deletion leaves no content to checksum afterwards, and a guide that didn't exist yet had none beforehand. Both fields are optional, so rely on the required `action` field (`"created"`, `"updated"`, `"deleted"` or `"unspecified"`) to classify the event.